**After several fallback answers in a row, I assumed the Claude SDK thread helper would have switched `model` over. It still sends my original one. What am I missing?**

The helper never makes that switch; it keeps the `model` and `fallbacks` you set. With message threads (beta) and server-side fallback on the Claude API, moving the conversation is your step. Take the helper's params (`thread.params` in Python), set `model` to the `model` in the `fallback_message` entry of `usage.iterations`, leave `fallbacks` out, and start a new thread from them. The API stores this thread at once, and it stays on the fallback model. Use parameters that this model accepts: the fallback attempt might have run with different settings, so values copied from your first request might be rejected.